**The `--client-label` option of `claude self-hosted-runner`**

`--client-label` is an option that Claude Code 2.1.248 added to the `claude self-hosted-runner` command. It overrides the label that the self-hosted runner registers with. When no override is given, the label defaults to the hostname.

```bash
claude self-hosted-runner --client-label <label>
```

The environment variable `SELF_HOSTED_RUNNER_CLIENT_LABEL` is an alternative way to supply the same label.